**Q: After a company restructuring, we may ask to move our Claude Enterprise organization under a different parent organization. Our groups and roles come along, right?**

They don't. When a Claude Enterprise organization is moved from one parent organization to another, its groups and roles become undefined, and you need to re-create them. Groups are managed at the parent organization level and propagate down to child organizations.

A move like this happens on request and is rare in practice. If you do request one, plan time to rebuild your role-based permissions afterward: re-create custom roles under Organization settings > Roles, re-create groups under Organization settings > Groups, and assign the groups to the roles again.